### Two ID prefixes in one `generated_files` array

**Q:** Funny thing: I'm looking at chat messages from Claude's Compliance API, and `generated_files` has some IDs starting `claude_file_` and others starting `claude_gen_file_`. Is my data corrupted, or is that normal? And which URL takes which?

**A:** That is normal; the array holds IDs in both forms. The two endpoint families treat them differently:

| Endpoints | `claude_file_...` | `claude_gen_file_...` |
| --- | --- | --- |
| `/v1/compliance/apps/chats/generated-files/*` | Accepted | Accepted |
| `/v1/compliance/apps/chats/files/*` | Accepted | Rejected |

For content or metadata, send every ID from `generated_files` to the generated-file endpoints, whatever its prefix. A `claude_gen_file_...` ID sent to a file endpoint returns a 400 `invalid_request_error` that begins `Invalid claude_file_id format:`.